The MUG-7 sample run in Anthropic's inventory agent tutorial for the Claude API shows interleaved thinking, meaning reasoning after each tool result, picking the next call. Its records are invented, and the thinking and answer text are illustrative. Given 140 units in stock and 45 sold per week, `claude-opus-5-6` estimates about 3 weeks of cover and requests supplier SUP-2. A 4-week lead time then implies a gap of about 1 week.

```text
[thinking] 140 units at 45 a week is about 3 weeks. I need the lead time for SUP-2.
[tool_use] SUP-2
[thinking] The lead time is 4 weeks, so there's a gap of about 1 week.
```